**Reading a shared artifact in Claude Code**

Reading a shared artifact means having Claude take in a page that someone else shared with you. An artifact is an interactive web page that Claude Code publishes to claude.ai on Pro, Max, Ultra, Team, and Enterprise plans. Either give Claude the page's URL or attach it from the `/artifacts` command. Claude Code can also write the page's full source to a local file, and Claude can open that file.